Marta maintains a Zoom chat app for a warehouse team and wants it to alert staff when a shipment arrives. She looks up which permission covers sending those alerts and finds two candidates in the classic scope reference (`classic-scopes.md`) of the Zoom plugin in Anthropic's knowledge-work-plugins repository.

Under the category Special&ChatBot, Zoom's classic OAuth scopes, which are the named permissions an app holds, include `app:notification:read`, described as "View chat app notification", and `app:notification:write`, described as "View and Manage chat app notification". Both are associated with the same single API, "Send app notifications". Marta might expect a sending call to appear only under the write scope, but the reference lists it under `app:notification:read` as well. The two entries differ in name and description, while their API lists are identical.